Two researchers at the same lab ask Claude Code to study a repository before changing it. In one session a write to a `.devcontainer` file goes through, in the other it waits for approval, and they want to know why.

Both were in `plan` mode, the permission mode for exploring a codebase, and `.devcontainer` is a protected path, one of the few locations holding repository state or Claude's own configuration. In `plan` mode the outcome depends on the session:

- In an interactive terminal session with bypass permissions available, protected-path writes can be allowed.
- Otherwise, they are routed to the auto mode classifier when it reviews commands during planning.
- When the classifier doesn't review commands during planning, the user is prompted.

To explain the difference, each researcher should first check whether the session was an interactive terminal one launched with bypass permissions enabled.